Adding text annotations to a PDF form without fillable fields calls for a record of each page's size and each field's position and content. Page numbers and dimensions go in a `pages` list; fields go in `form_fields`, each with six keys, as in this sample checkbox entry:

```json
{
  "page_number": 1,
  "description": "US Citizen Yes checkbox",
  "field_label": "Yes",
  "label_bounding_box": [260, 200, 280, 210],
  "entry_bounding_box": [285, 197, 292, 205],
  "entry_text": {"text": "X"}
}
```

The sample text field instead sets both `text` and `font_size`, as in `{"text": "Smith", "font_size": 10}`. The file with this layout is `fields.json`, defined in FORMS.md of the pdf skill in anthropics/skills.